Rafael administers Claude for a logistics company on the Enterprise plan. Staff will soon have Claude in a panel beside their Google documents, and he is updating the internal page that lists which plan features cover which tools. He needs to know whether the features already on his list reach this new panel.

Three of them do. According to Anthropic's announcement of October 6, 2026, on the Enterprise plan the Compliance API, customer-managed encryption keys, and OpenTelemetry audit export apply to the Claude for Google Workspace add-on too. The add-on is the public beta that opens Claude in a sidebar in Google Docs, Sheets, and Slides. Rafael can mark all three features as applying to it. His page should keep the plan condition: the add-on was offered on all paid plans, while the statement about these three features was made for Enterprise.